**`"shell": "powershell"` and `"onFailure": "block"` for guard hooks in Claude Code**

`"shell": "powershell"` and `"onFailure": "block"` together keep a PowerShell guard hook reliable in Claude Code on Windows. The first keeps the hook running in PowerShell rather than in Git Bash. The second (v2.1.295 or later) makes a failure or a timeout block the call whether or not Git Bash is present. A guard with `onFailure` unset stops blocking on failure as soon as Git for Windows is installed and Claude Code finds Git Bash.